**Listing only personal, uploaded or Git-synced marketplaces**

To see just the personal plugin marketplaces of members in a Claude Enterprise organization, pass `user` as `owner_type` on the Claude API call `GET /v1/organizations/plugin_marketplaces`; pass `organization` for organization-owned ones. To separate upload-based marketplaces from repository-synced ones, use `manual`, or one of `github`, `gitlab` and `public_git`, in the `source` parameter. No filter will surface Anthropic's own catalog, the `directory` source, because it is never part of this list.

```bash
curl "https://api.anthropic.com/v1/organizations/plugin_marketplaces?owner_type=user&source=manual" \
    -H 'anthropic-version: 2026-10-21' \
    -H "Authorization: Bearer $ANTHROPIC_API_KEY"
```